**My teammate says she already submitted the API key for Claude Tag through a setup link. I assumed that finished the job, but apparently something's still pending. Where do I look?**

A credential submitted through a setup link still needs an admin's sign-off. It waits with the status **Approval needed** until an admin reviews and approves it.

You'll find it in admin settings, on the **Requests** tab of **Notifications** or **Home**. The direct address is https://claude.ai/admin-settings/notifications?tab=requests. Review the submitted credential there and approve it. The credential belongs to a connector, which is what lets Claude act in one of your tools from Slack channels using its own account in that tool.